The SuperMe connector for Claude provides ten tools, as shown on its Claude marketplace listing. Two names begin with ask, two with people, two with file and four with work_group. The full list is:

```
ask
ask_read
people_search
people_profile_read
file_upload
file_read
work_group_list
work_group_create
work_group_update
work_group_delete
```

SuperMe's listing describes the connector as a way to ask experienced people about one's work and get multiple perspectives.